**Keeping an eager-streaming retry handler narrow**

A catch-all around a Claude API stream would treat failed authentication or a rate limit as though the tool input were malformed. Since the guard for `eager_input_streaming` tools, whose input arrives unbuffered and unvalidated, wraps the whole stream or tool runner loop, such failures can reach it too. Limit the number of retries, act on nothing but the parse failure, and rethrow the SDK's typed API errors, among them `AuthenticationError` and `RateLimitError`.